**Pre-launch checklist: a model gateway that validates Microsoft Entra ID tokens**

Use this list when a self-hosted Claude Managed Agents server has `inference.provider` set to `gateway`, and the gateway checks Entra ID tokens against its own app registration.

- [ ] **The gateway doesn't need to identify people.** Tokens from the `azure` supplier name the server's Azure identity and no person. If the gateway must know which person is calling, stop here and use the `oauth_exchange` supplier.

- [ ] **The credentials block is in the settings file.**

```yaml
inference:
  credentials:
    supplier: azure
    azure: { scope: "api://11111111-2222-3333-4444-555555555555/.default" }
```

- [ ] **`scope` points at the gateway's registration and nothing else.** The value is that registration's application ID URI or application ID, followed by `/.default`. A token for a different resource would let whoever runs the gateway act as the server at that resource.

- [ ] **The server has its own Azure identity.** The token is issued to that identity. Set it up the same way as for Microsoft Entra ID under the Microsoft Foundry provider.

- [ ] **Any required app role is already assigned.** Assign the role to the server's identity before the server starts. An assignment made later takes effect only when the server gets another token.

- [ ] **The log confirms a credential.** After the restart, find the `upstream credential resolved` line, which names the provider. This example comes from an Amazon Bedrock setup:

```text
level=INFO msg="upstream credential resolved" provider=bedrock
```

The line means that a credential was found. It is no proof that your account has a model enabled, and a missing model appears as a `session.error` on the first turn that uses it.

- [ ] **A real turn has passed through the gateway.** Run it under the identity that your servers will use, before you rely on this supplier.